The CDK stack in anthropics/riv2025-long-horizon-coding-agent-demo, an archived demo repository, outputs six values once it has been deployed. `EcrRepositoryUri` is where Docker images are pushed. `EcsClusterName` and `EcsServiceName` name the ECS cluster and service. `EfsFileSystemId` identifies the EFS filesystem, and `LogGroupName` gives the CloudWatch log group. `AnthropicApiKeySecretArn` is the ARN of the secret, whose value is set manually. The infrastructure README says to save these outputs, since they are needed for deployment.